**Can I catch broken Python without executing it?**

*Hello! Claude edits a mix of `.py` and Markdown files in my app using the Claude API's text editor tool (`str_replace_based_edit_tool`). I'd like one function to call after each edit that doesn't blow up on odd files.*

Parse the Python files with the `ast` module:

```python
import ast

def verify_changes(file_path):
    """Run tests or checks after making changes."""
    try:
        # For Python files, check for syntax errors
        if file_path.endswith(".py"):
            with open(file_path, "rb") as f:
                ast.parse(f.read(), file_path)
            return "Syntax check passed"
        return "No checks defined for this file type"
    except (OSError, SyntaxError, ValueError) as e:
        return f"Verification failed: {e}"
```

A `.py` file is opened in `"rb"` mode and passed to `ast.parse(f.read(), file_path)`. `OSError`, `SyntaxError` and `ValueError` become a "Verification failed" message. Your Markdown files get "No checks defined for this file type". The helper checks only syntax, so run tests to confirm behavior.